**Q: I expected one polished, combined answer from the Claude Cookbook's `FlexibleOrchestrator.process()`. What does it actually hand back?**

A Python dictionary with two keys, holding the orchestrator's analysis and the separate worker outputs:

```python
return {
    "analysis": analysis,
    "worker_results": worker_results,
}
```

The orchestrator is the LLM that plans the subtasks, and `analysis` is its explanation of the task. Each item in `worker_results` comes from one worker LLM and is a dictionary with `type` (the approach name), `description` (the subtask instructions) and `result` (the generated content). The method prints every result under its own heading and returns them side by side. It makes no final LLM call to merge them, so producing a single combined piece is a step you would add yourself.